Claude for Foundation Models, the beta Swift package for calling Claude through Apple's Foundation Models framework, has separate requirements for shipping and for developing. To ship, an app uses either App Attest, which lets it ship without a back end, or a proxy on your own back end. App Attest doesn't work in the Simulator. Developing without App Attest calls for a Developer API key scoped to one workspace, obtained from the Claude Console.